**What does Claude look at in an LBO template before building, under the lbo-model skill?**

Anthropic's lbo-model skill defines a template analysis phase for leveraged buyout (LBO) templates with six steps:

1. Map the structure, noting which sections feed into others.
2. Understand the timeline: which columns are which periods, whether a "Closing" or "Pro Forma" column exists, and where projections start.
3. Identify input cells versus formula cells.
4. Read the row labels carefully instead of assuming what calculation is expected.
5. Check for existing formulas.
6. Note template-specific conventions, such as sign conventions, subtotal structures and separate tabs for different components.

All six come before any formula is filled in.